The team behind a language tutoring chat streams Claude's replies to learners from a Ruby backend. They wrote a watchdog thread that kills the connection if the text stops arriving for a minute, and they would like to delete it.

The Anthropic Ruby SDK already watches for silence. Once a stream has started, it fails by default after 5 minutes without data. The `stream_idle_timeout` setting changes that limit: it takes a number of seconds, or `nil` to remove the limit entirely. It can go on the client or in a request's `request_options`.

```ruby
anthropic = Anthropic::Client.new(stream_idle_timeout: 60)

stream = anthropic.messages.stream(
  max_tokens: 1024,
  messages: [{role: "user", content: "Quiz me on French greetings."}],
  model: Anthropic::Model::CLAUDE_OPUS_5_6
)

stream.text.each { |text| print(text) }
```

With a value of 60, a started stream that sends nothing for one minute fails, matching what the watchdog did.